**Q: We use Clarity processes in Duvo quite a bit. Which tools does the Duvo plugin give Claude for them, and what are the exact names?**

The Duvo plugin's listing in the Claude marketplace says you can pull up Clarity processes once your Duvo workspace is connected. Its Clarity tools include these five:

- `createClarityProcess`
- `createClarityProcessLabel`
- `createClarityProcessLink`
- `createClarityLandscapeNode`
- `assignClarityProcessLabels`

Four of them are creation tools, for a process, a process label, a process link and a landscape node. Labels get two separate tools: `createClarityProcessLabel` makes a label, and `assignClarityProcessLabels` assigns labels to processes.